**Finding the export prompt and the paste box in Claude**

A person migrating from another AI provider needs both a prompt that gets the old service to list its memories and somewhere in Claude to put the answer. Both appear together: the recommended export prompt is displayed alongside a text box that accepts the pasted output. They are part of Claude's memory import flow, an experimental feature on the web and Claude Desktop that Enterprise organizations using the older, legacy memory experience can't currently access.